Two tool names, `staircase_query` and `staircase_fetch_evidence`, make up the whole tool list of one Claude marketplace plugin. That plugin's job is to bring live customer intelligence, including customer sentiment, risk, engagement and insights, from Gainsight's Staircase AI into Claude. The listing that names this pair of tools is Gainsight (Staircase AI), whose tagline is "Power AI Workflows with Customer Context."